**How do I get the Admin API methods in the Anthropic Rust SDK?**

*New to this crate. I want to register a bucket for customer-owned storage and can't work out what to enable.*

They are behind a feature named `admin`. Turn it on with Cargo:

```bash
cargo add anthropic --features admin
```

Those Admin API methods are what the Rust SDK uses for customer-owned storage, the Enterprise Frontier Safeguards (beta) option that keeps a workspace's Sealed Safety Data in a bucket in your own cloud account. To authenticate the calls, set `ANTHROPIC_AUTH_TOKEN` to an access token with the `org:admin` scope from an account that has the admin role, and unset `ANTHROPIC_API_KEY`.